**Expired credentials with gcloud, a helper script or a credentials file**

A platform engineer at a game studio gets three tickets in one morning, each reporting HTTP 401 or missing or expired credentials in Claude Desktop. The studio runs Claude Desktop on 3P with Claude Models on Google Cloud (Anthropic managed), the Claude API operated by Anthropic and billed through Google Cloud. None of the affected users relies on in-app Google sign-in.

What to check depends on how each device gets its Google credentials:

- **gcloud sign-in**, for users with the gcloud CLI: the user has a current gcloud sign-in.
- **Helper script**, where the organization's own tooling gets Google access tokens: the script prints a current token.
- **Credentials file** distributed to devices: the credential that the file holds or points to is still valid.

The engineer identifies each user's method and runs the matching check.